A furniture retailer's platform engineer wants Claude Enterprise to call the company's internal stock lookup server. She deploys everything else on Kubernetes and expects to adjust this deployment through settings rather than custom code.

MCP tunnels in Claude Enterprise match that way of working. The tunnel stack, meaning the components she runs in her own network, is configured through proxy settings and chart values. The stack's proxy is `mcp-proxy`, the component that connects to her MCP servers on the ports and protocols configured in her routes. The chart values are relevant because she deploys with Helm on Kubernetes.

Before editing anything, she should open Anthropic's Configuration reference for MCP tunnels in Claude Enterprise, which covers both proxy settings and chart values: https://platform.claude.com/docs/en/agents-and-tools/mcp-tunnels/claude-enterprise/configuration